The AES auditing system is a multi-agent system, meaning that it is made up of several AI agents, and it is powered by Claude on Google Cloud. Anthropic's case study on the energy company says that the system can process hundreds of pages of safety documentation, evaluate compliance, and generate comprehensive audit reports. AES developed it to automate its internal safety audit process.